"Stop once you have spent about five dollars" reads the last line of the system prompt for a podcast producer's agent, which runs on Claude Managed Agents and gathers background on upcoming guests. The producer wants a firm limit on each run instead of a polite request.

Session budgets supply that limit. A session budget places a hard dollar cap on one Managed Agents session. The amount is given in cents, so a $5 ceiling is written as "500".

Anthropic classes session budgets, along with output caps, as tradeoffs: levers that exchange cost for intelligence. They differ from free wins such as prompt caching, which cut spend with quality intact, so the producer should size the cap to what a guest brief needs. A workspace spend limit is a separate control that serves as the backstop for both kinds of lever.